`default` is the name of the environment that installing the `cma-server` Helm chart creates for self-hosted Claude Managed Agents on Kubernetes. The install saves the environment's key in the Secret `cma-environment`, which lives in the namespace `cma` and not in `cma-server`. To see the result, read the Job's log:

```bash
kubectl -n cma-server logs job/cma-server-environment-default
```

The output is one line, beginning with `filled Secret cma/cma-environment`.